Four business units at an energy company each run their own Claude organization, and the admin of one worries that whoever moves first will pick the company-wide administrators alone.

Enrollment in Claude centralized management, a beta on Enterprise plans, is an approval flow in which every child organization (each unit's Claude organization) signs off on who will run the parent organization, the company level. The person starting setup at admin.claude.com proposes parent admins from the organizations they administer, and starting counts as approval for those organizations. Eligible admins of the remaining child organizations review the proposal, can nominate admins from their own organizations, and approve. The last approval enrolls the parent, which can't be undone. Everyone proposed who is still eligible at completion becomes a parent organization owner, so proposals deserve care. Owners can add admins afterward on the Admin roles page.